An engineering manager at a logistics company has moved several Claude Code checks from single model calls to subagents that can inspect the code. Next he wants the same kind of checker to weigh in on permission requests, and he wonders whether it can attach there.

It can't. Claude Code agent hooks (`type: "agent"`, an experimental hook type that spawns a subagent with tool access) support the same events as prompt-based hooks, with one exception: `PermissionRequest`. His other checks can stay agent hooks on any event that prompt hooks support, such as `Stop`.

Switching to a prompt hook won't help him deny approvals either, because on `PermissionRequest` a prompt hook's `ok: false` doesn't deny the request. To deny an approval from a hook, he should write a command hook that returns `hookSpecificOutput.decision.behavior: "deny"`.